A lawyer who works alone out of a two-room office represents people hurt in crashes and falls. She worries that her clients get less than they would from a firm with dozens of staff, and she wants to know whether any software was made for practices her size. EvenUp, a North American legal startup profiled in Anthropic's customer case study, makes an AI platform for personal injury (PI) law firms. The company built it around a single idea: an injury victim's case shouldn't be weaker just because their firm is smaller. Solo practitioners use the platform, and so do multi-state firms, across the whole case lifecycle. Claude models do the reading, extraction and reasoning inside it, so her one-person practice would be on the same platform that the larger firms use.